Many parameters and training on vast quantities of text describe a class of AI model that can condense information into a summary, respond to questions, write text resembling a person's, and more. Claude, the AI assistant for life and work that Anthropic builds, is based on a model of this class, one that was fine-tuned and also trained using reinforcement learning from human feedback (RLHF). The class goes by the name large language model, shortened to LLM.